**Q: Session stopped with `budget_reached`. Is it dead? Do I start over?**

It is paused, and you can continue it. In Claude Managed Agents (beta), a session created with a `budget` has a hard dollar cap on what it can spend. Once spending reaches that cap, the session pauses with `budget_reached`. To resume, either change the budget or remove it.

Before entering a new figure, check the unit, because it may explain why the pause came early. The amount is written in cents: "500" caps the session at $5, and a $20 ceiling is "2000". The cap is something you opt into at session creation by supplying `budget`. Scheduled deployments have a counterpart called deployment budgets.